A pull request for a florist's order-triage service adds process-wide SIGTERM and SIGINT handlers so that the agent runner stops cleanly on deploy. That runner lives inside the HTTP server that receives webhook notifications, and the server already has its own shutdown sequence.

The reviewer should ask for a change. In Claude Managed Agents (beta), an SDK self-hosted worker that runs inside a webhook server must not take over the server's signals. The cancellation belongs in the server's own shutdown hook.

Some cancellation code is needed, since the SDK's `EnvironmentWorker` installs no signal handlers. Once the hook cancels it, the worker shuts down any running session before it exits and uploads new and changed files to attached memory stores. A dedicated signal handler is the right approach for a different layout, in which the SDK worker is its own process.